How do you encrypt secrets that are still stored unencrypted before you redeploy an old release of self-hosted Claude Managed Agents with Docker Compose? Work in the new Compose directory. Bring up the server there, then execute the server binary inside its container. The binary's path includes a platform folder, which `uname -m` decides: aarch64 maps to `linux_arm64` and x86_64 maps to `linux_amd64`. The subcommand that does the encryption is `reseal`.

```bash
docker compose up --build -d cma-server
docker compose exec cma-server sh -ec '
  case "$(uname -m)" in x86_64) plat=linux_amd64 ;; aarch64) plat=linux_arm64 ;; esac
  exec "/opt/cma-server/bin/$plat/cma-server" reseal -config /etc/cma-server/config.yaml'
```